Wedding toasts cannot be marked right or wrong, and the team behind a speech-drafting app has no rubric yet. They still wonder whether Claude could do the job acceptably while spending less on each draft.

An effort sweep on the Claude API can run in cost-only mode for this case. Effort is a setting that exchanges cost for intelligence, and a sweep tries several levels on the same tasks. Cost-only mode uses the same configuration matrix with no pass-rate column. For each task, it lays the outputs from every effort setting side by side, so a person can read the toasts and judge quality directly.

Some limits hold. The report states plainly that the cost-only mode ran, and nobody invents a grader to fill the gap. The runs are real API spend. With no outcome check, lowering effort remains an unapplied proposal.